Priya built an AI agent on the Claude API that reviews a long backlog of supplier quotes. It runs well for a while, but the conversation keeps growing, and all of it has to fit in Claude's context window, the space that holds what Claude reads in a request. Her first fix was to delete the oldest messages, which threw away what the agent had learned.

Server-side compaction, a beta feature of the Claude API, fits this problem better. It replaces the older messages with a summary that Claude writes. The summary is much shorter than those messages, so the agent can keep working. Priya turns it on with the beta header `compact-2026-09-04`, sends one extra request with `compaction={"type": "summarize"}`, and puts the returned summary where the old messages were. Afterward, Claude knows only what the summary says about them.